Planning the first quarter of 2025, the solo developer of a greeting card verse generator listed what her app ran on: birthday verses on Claude 2.1, sympathy cards on Claude Sonnet 3, and a forgotten holiday mode on Claude 2. She wanted to know which of these needed migration work.

All three did. On January 21, 2025, Anthropic announced the deprecation of the Claude 2, Claude 2.1, and Claude Sonnet 3 models in a single notice, pointing readers to the Model deprecations page for more.

Moving one mode from Claude 2 to Claude 2.1, or from either to Claude Sonnet 3, would only have swapped one deprecated model for another. To pick a replacement, she could use the Models API, which queries the models available on the Claude API and validates model IDs.